A strategy consultant is advising a client that wants to enter a new disease area. The client's question is simple to ask and hard to answer: is this field already packed with competitors, or is there open ground?

The DrugBank plugin for Claude runs landscape analyses for exactly this kind of question. A landscape analysis maps the drugs, targets, trials and sponsors in a disease area or in a drug class, and shows where the field is crowded and where it is underexplored. The data comes from DrugBank's Biopharma OS, which requires an active account.

The consultant can ask Claude, through the plugin, to map the disease area the client is considering. If she wants the result saved as a landscape, the connector can build one when she asks, using `build_landscape` or the landscape builder agent through `run_agent`.